Moving rate limit code for Claude from Python to TypeScript means changing snake case to camel case, and moving it to PHP also swaps dots for arrows. For organization limits, Python's `client.organization.rate_limits` becomes `client.organization.rateLimits` in TypeScript and `$client->organization->rateLimits` in PHP. For workspace limits, `client.organization.workspaces.rate_limits` becomes `client.organization.workspaces.rateLimits` and `$client->organization->workspaces->rateLimits`. All six paths lead to the Rate Limits API, which needs Admin API credentials.